**Do I need to request activation before calling the project tag endpoints?**

*I'm scheduling the work for our Claude Enterprise chargeback integration and want to know how much time to allow for an opt-in step.*

You don't need to allow any. When a Claude Enterprise organization is eligible, it already has access to the Admin API for project tags, the beta API that sets labels like `cost_code` on claude.ai projects, and there's nothing to turn on. What you should confirm is eligibility itself. The Claude Help Center article [Track spend by cost code with project tags](https://support.claude.com/en/articles/18251257-track-spend-by-cost-code-with-project-tags) tells you how to find out whether your organization qualifies. Setup is a separate matter from access: an organization owner still has to create a tag key, the category that you report on, in claude.ai.